**Startup warnings about the claude.ai Project in Claude Code**

`ignored the invalid` in the startup line of an interactive Claude Code session means that the value it names isn't valid, so the next source in the order supplied the usage-report Project. Correct the named value.

`No claude.ai Project for usage reports` at the start of the line means that the named value is neither a Project UUID nor a Project ID. Copy the ID again from the Project's address, taking the part after `/project/` and before any question mark. If the line says to ask your administrator, they need to fix managed settings or the organization default.